**Project tag response has a `chan_` value in `claude_project_id`. Why?**

The project belongs to the new projects experience in claude.ai. For that kind of project, the beta project tag endpoints put the project's `chan_` ID in the `claude_project_id` field of the response, so the value you see is expected.

claude.ai has two kinds of project, classic projects and projects in the new projects experience, and this `chan_` rule is about the second kind. If your code validates or stores `claude_project_id`, make sure that it accepts a `chan_` ID, or it will reject valid responses for these projects.